To help Anthropic understand usage patterns, a developer building an integration on the legacy Usage and Cost API should identify the application in its requests. An integration that pulls reports from `/v1/organizations/usage_report/messages` for a Claude Console organization does this with an HTTP header, `User-Agent`, set to a value such as `YourApp/1.0.0 (https://yourapp.com)`.